A developer working in Go or C# who wants to control Claude's tool calls looks for `ToolChoice` in the Claude SDK for that language. In Java or PHP, the identifier to look for is `toolChoice`. These two spellings differ only in the case of the first letter, and both refer to the same request setting, which the Claude API names `tool_choice`.